A help desk technician at an engineering firm expects tickets after next week's change, which cuts Claude Desktop off from optional online services. He wants to know what staff will notice on their Windows and Linux machines.

The change is `disableNonessentialServices` set to `true` in Claude Desktop on 3P (third-party deployments). With this key on:

- Artifacts still render locally, but without online videos.
- Excel files in the Code tab preview only through Claude's workspace, which is the local VM.
- Spellcheck underlines are off on Linux.

Windows is an exception for spelling: it still downloads a dictionary for a language that it cannot check natively. The technician can treat a missing video in an artifact, or unmarked typos on Linux, as expected results of the setting.